**Q: I'm checking which tools the DocSend connector gives Claude before we roll it out. Which ones cover visibility into activity, permissions and contacts?**

Six tools in the DocSend connector for Claude fall into that group. For listing, `list_spaces` covers your Spaces, the Dropbox DocSend containers for shared content. For engagement, there are `list_space_events` and `list_visits`. Permissions have one tool for listing and one for changing a setting: `list_space_permissions` and `set_space_permission_visibility`. Contacts are handled by `search_contacts`. Five of the six are list or search tools, and `set_space_permission_visibility` is the only one whose name indicates that it sets something. The connector's Claude marketplace listing states that Claude works with your authorized DocSend data while respecting your existing access controls.